Chidi's server for a community theater needs a numbered failure for "seat already taken", so that the client can offer another seat. Nothing in the standard covers seating, and he is unsure which numbers he may use.

The Model Context Protocol (MCP), specification version 2026-07-28, says that new error codes for purposes it does not define SHOULD be allocated outside the JSON-RPC reserved range, `-32768` to `-32000`. The remainder of the integer space is available for application-defined errors. Chidi chooses 1001:

```json
{
  "jsonrpc": "2.0",
  "id": 7,
  "error": {
    "code": 1001,
    "message": "Seat already taken"
  }
}
```

The number 1001 is his own choice and has no meaning in MCP. It meets the rule that codes MUST be integers, and it stays clear of the legacy codes (`-32000` to `-32019`) and the codes reserved for the specification (`-32020` to `-32099`).